Managing Confident AI organizations, projects, members, roles, governance policies, and API keys through code is done with the Confident AI Admin SDK (`confidentai`). The Claude marketplace lists a plugin whose skills are built for this programmatic administration with that SDK. The plugin is called Confident AI Client, and its page is claude.com/marketplace/plugins/confident-ai-client.